People who have never used git can still get their ideas into version control: working in claude.ai or Cowork, they let Claude commit the markdown on their behalf through a connector to a system like GitHub. This depends on a single upfront job by the platform or engineering team, in which someone technical creates the repository location and sets write permissions, since many contributors will come from across the organization. Anthropic's AI-native SDLC playbook calls that location the intent home, where `intent.md` proto-specs are kept.